An IT administrator at an architecture firm has a ticket from a designer: one conversation rejects everything she types, while her other conversations are fine. The firm uses Claude Desktop on third-party (3P) behind an LLM gateway, so the gateway's logs are the place to investigate.

The administrator searches those logs for the provider's response to a failed request that carries earlier thinking blocks. Two messages matter: one saying that a thinking block is `bound to a different conversation`, and one saying that a thinking block's signature is invalid. On finding either, the administrator sets the provider's response beside the response that the gateway returned for the same request. If the status code or the error body differs, the gateway changed the error on its way back, and the next step is to check the gateway requirements for preserved thinking.